**With around $100 per run, should I go with a top model directing Haiku workers or plain Sonnet by itself?**

Plain Claude Sonnet 5.5 scored higher on average in Anthropic's internal defect-search benchmark, a 22-million-token Python bug search on Claude Managed Agents. Alone, it had a mean F1 of 0.760 for $103 USD per run. The three orchestrators (Claude Opus 5.5, Claude Fable 5.1, and Claude Fable 5.2) with Claude Haiku 5.5 subagents landed between 0.677 and 0.716, for $47 to $88 USD. All three still beat Claude Haiku 5.5 alone, at 0.577 for $25 USD.

One caution: Claude Sonnet 5.5 alone ranged from 0.669 to 0.788 across ten runs. Its seven November 2026 runs all scored below its three October runs, for an unknown cause.